The vidIQ connector in the Claude marketplace, which gives Claude creator intelligence and content workflows across YouTube, Instagram and TikTok, lists two earnings tools. They are `vidiq_video_earnings_estimate` and `vidiq_earnings_calculate`. Its tool list also contains `vidiq_balance` and `vidiq_submit_feedback`. All four follow the connector's naming pattern of starting with `vidiq_`.